**Q: I turned on Slides in the Claude for Government admin portal and saved, but my team says nothing changed. Also, can I pilot it with just a few people?**

Have them restart Claude Desktop. After an administrator turns on the **Design** or **Slides** setting, members get the change when they restart the app. They also need Claude Desktop 6.6395.0 or later, which these beta features require.

A pilot is possible too. The switch can be turned on for some members only, by turning the feature on for one group. Since **Design** and **Slides** are separate settings, members see the card and the command (`/design` or `/slides`) only for each one that is turned on.